**Fewer fix requests on complex Claude Code work**

To have Claude find its own mistakes instead of waiting for you to report them, give it a means of checking the result. Putting expected output, screenshots, or test cases in the prompt does this, and these are called verification targets. Finding problems early also depends on pacing: finish a single file, run a test on it, and move on only afterward. That practice is known in Claude Code as testing incrementally.